**Q: I've worked with bank feeds in QuickBooks for years and want to know what the Claude plugin exposes. What are its bank feed tools called, and is there anything for rules?**

In the Intuit QuickBooks Plugin for Claude, these tools share the `bank_feed_` prefix. The plugin's Claude marketplace listing includes, among others:

```
bank_feed_categorize
bank_feed_get_match_candidates
bank_feed_list_connections
bank_feed_list_transactions
bank_feed_review
bank_feed_sync
bank_feed_transaction_import_start
bank_feed_undo
```

Rules are covered too, with four tools whose names correspond to creating, listing, updating and deleting:

```
bank_feed_create_rule
bank_feed_list_rules
bank_feed_update_rule
bank_feed_delete_rule
```

Note the plural in `bank_feed_list_rules`; the other three rule tools end in the singular `rule`.